**Can a hook see which files a shell command modified?**

*Sometimes Claude changes files by running a Bash command instead of using the edit tool. Is there any way to find out afterward what it touched?*

In a Git repository, yes. Claude Code v2.1.269 or later can record what changed under the repository while a Bash command ran and deliver it to a PostToolUse hook in `tool_response.bashEditDiff`.

Coverage has gaps. Files that Git ignores and files in submodules are left out, and background or read-only commands have no diff. Recording happens in every permission mode only when the `bashEditDiffEnabled` setting turns it on; otherwise it is limited to auto mode and `bypassPermissions` mode when Claude Code directs Claude to edit through Bash. The feature is a best-effort public beta, suited to finding what to review, not to enforcing policy.